Reading a million cached tokens for $0.20 when a million base input tokens cost $8 works out to a 0.025x multiplier, and two Claude models have exactly these figures: Claude Fable 5.2 and the limited availability Claude Mythos 5.2. Placing those million tokens in the prompt cache costs $10 for the 5-minute cache or $16 for the 1-hour cache. A million output tokens from either model cost $40. All of these amounts are in US dollars.